A translation agency routes book-length jobs to different Claude models depending on the client. Long chapters sometimes stop before the end, and the developer wants to know which routes can pick up a cut-off chapter in a follow-up request.

Resumable Messages (beta, header `resumption-2026-10-08`) lets a paused response continue through a resumption token, and it has a defined list of supported models:

- Fable: `claude-fable-5-2`, `claude-fable-5-1`, `claude-fable-5`
- Mythos: `claude-mythos-5-2`, `claude-mythos-5-1`, `claude-mythos-5`
- Opus: `claude-opus-5-6`, `claude-opus-5-5`, `claude-opus-5`, `claude-opus-4-8`
- Sonnet: `claude-sonnet-5-6`, `claude-sonnet-5-5`, `claude-sonnet-5`
- Haiku: `claude-haiku-5-5`

The developer can compare the agency's routing table against these fourteen model IDs and send the long jobs to ones that appear here. `claude-opus-4-8` is the only listed model with a version number below 5, and `claude-haiku-5-5` is the only Haiku model listed.